**Share resources with this group** is a visibility setting on a group in a Claude organization. It has to be turned on for the group to appear when you try to share a skill, and an organization owner is the one who turns it on. Sharing a skill with a group is available on Enterprise plans only. If a group you expect is missing, contact your organization owner.